Jonas maintains a Python chat service for a bike repair chain. He planned to discard old messages once the server held the conversation, and he is deciding what to do when a follow-up can't attach to it.

With Claude API message threads (beta, `message-threads-2026-08-12`), recovery means resending everything on a new thread. Jonas therefore has to keep his own copy of the system prompt and full history.

```python
THREADS = "message-threads-2026-08-12"
LOST = ("thread_not_found", "thread_already_continued", "thread_continue_in_flight")
whole = fixed | {"system": system, "messages": history}
whole["thread"] = {"type": "create"}
try:
    m, marks = timed_stream(betas=[THREADS], **request)
except (anthropic.NotFoundError, anthropic.BadRequestError) as e:
    details = e.body.get("error", {}).get("details") if isinstance(e.body, dict) else None
    if (details or {}).get("error_code") not in LOST:
        raise
    m, marks = timed_stream(betas=[THREADS], **whole)
```

`fixed` holds settings shared by all requests, `request` is the continue call, and `timed_stream` is a local helper that sends it. Errors with any other code are re-raised.